**Q: Aurora only shows me Consilio data I already have access to, right?**

Right, according to Aurora's Claude marketplace listing. Aurora is the read-only connector that lets Claude search Consilio matters, workspaces and documents, and its listing states: "Every response is scoped to what you're already entitled to see on the Consilio web products."

The boundary, then, is the user's existing entitlement on Consilio's web products. By the listing's account, a matter or document that a user is not entitled to see there falls outside what the connector returns to that user. The listing applies this scoping to every response, whether the request is finding a matter, listing its workspaces or running a full-text document search.